An agent that sets up lab workstations for a university hits an installer that waits for keyboard input. The command never finishes, and the whole job stalls behind it.

Handling this falls to the application that implements Claude's bash tool (`bash_20250124`), since it owns the shell in which Claude's requested commands run. An implementation is incomplete without a timeout. When a command hangs, the timeout must kill the shell along with every process that shell started, and afterwards restart the session.

In Python, the groundwork is laid at launch. Passing `start_new_session=True` places bash in a process group of its own, which lets the timeout reach all of its children:

```python
import subprocess

process = subprocess.Popen(
    ["/bin/bash"],
    stdin=subprocess.PIPE,
    stdout=subprocess.PIPE,
    stderr=subprocess.STDOUT,
    start_new_session=True,
    text=True,
)
```

The restarted session begins clean, without the previous working directory, environment variables or running processes.